**`.ps1` status line scripts in Claude Desktop on 3P**

A `.ps1` file is one of the program types that Claude Desktop on third-party (3P) accepts on Windows for its status line, the line of your organization's text above the message box. The app runs such a script in Windows PowerShell, not PowerShell 7. You point to it with the `command` field of the `sessionStatusLine` key, doubling each backslash in JSON:

```json
{ "sessionStatusLine": { "command": "C:\\Program Files\\Example\\status-line.ps1" } }
```